**Admin path for custom connector install links**

The admin path lets organization Owners prefill the org-wide dialog for adding a custom connector, an MCP server added to Claude by URL. It takes the same query parameters as the regular custom connector install link:

```text
https://claude.ai/admin-settings/connectors?modal=add-custom-connector&connectorName=NAME&connectorUrl=ENCODED_URL
```

Here `modal` must be `add-custom-connector`, `connectorName` is the display name, and `connectorUrl` is the percent-encoded MCP server URL.